WordPress Lead Generation & CRO - Automations.app, a Claude marketplace plugin that audits WordPress site URLs, compares results on qualified leads per 1,000 visitors. It does not judge results by clicks or signups alone. The measure counts leads that qualify and sets that count against traffic, in units of 1,000 visitors.